A property manager keeps lease agreements as PDF files and has been copying their text into a chat window, page by page, whenever a tenant asks about a clause. Her developer already sends maintenance photos to Claude through Amazon Bedrock and wonders whether the leases need a separate tool.

They do not. Claude on Amazon Bedrock reads and analyzes PDF documents just as easily as it handles images, which supports document analysis, summarization, and question answering. In Python, the developer reads the lease as binary data and places it in a `document` object next to the tenant's question, as the content of a user message:

```python
with open("./lease.pdf", "rb") as f:
    file_bytes = f.read()

content = [
    {"document": {"format": "pdf", "name": "lease", "source": {"bytes": file_bytes}}},
    {"text": "What does this lease say about pets?"},
]
```